# How to call an authenticated MCP server from Python

These steps use the Anthropic Python SDK and the MCP connector, the beta Claude Platform feature that links a Messages API request to a remote Model Context Protocol (MCP) server.

**1. Define the server.** Add an object to `mcp_servers`, the array that holds connection details. Three strings are mandatory. Set `type` to `url`, which is the only value supported at present. Give `url` an address that begins with `https://`. Choose a `name` that uniquely identifies this server.

**2. Add the credential if one is needed.** For a server that requires OAuth, put the Bearer token in `authorization_token`. The field is an optional string, so leave it out when the server asks for no token.

**3. Add the toolset.** The second component goes in `tools` and controls which of the server's tools are on and how they are configured. With only `type` and `mcp_server_name`, it enables every tool with the defaults.

**4. Send the request through the beta client.**

```python
client = anthropic.Anthropic()

response = client.beta.messages.create(
    model="claude-opus-5-6",
    max_tokens=1000,
    messages=[{"role": "user", "content": "What tools do you have available?"}],
    mcp_servers=[
        {
            "type": "url",
            "url": "https://example-server.modelcontextprotocol.io/sse",
            "name": "example-mcp",
            "authorization_token": "YOUR_TOKEN",
        }
    ],
    tools=[{"type": "mcp_toolset", "mcp_server_name": "example-mcp"}],
    betas=["mcp-client-2025-11-20"],
)

print(response)
```

**5. Check the version string.** This basic call passes `mcp-client-2025-11-20` in `betas`. The beta header listed for the MCP connector feature is `mcp-client-2026-11-21`. Avoid `mcp-client-2025-04-04` in new code, because that earlier version is deprecated.